Ingrid runs the infrastructure that hosts her company's Claude Code sessions on its own machines. Colleagues often re-open an old session and then give it no work, and she wants to know when such sessions are let go and how many there are.

Claude Code 2.1.337 changed the self-hosted runner for this case. A session re-opened with nothing to run is released at `--release-idle-session-min` if that is sooner than it would otherwise be released. The condition matters: the value applies to these sessions only when it brings the release forward.

For the count, the release provides a metric named `ready_idle_sessions`, which counts such sessions. Ingrid can watch `ready_idle_sessions` and review her `--release-idle-session-min` value with that number in hand.